The manager of a bike repair shop set up a sales summary last month. Today he says only, "run the weekly one," and he does not want to answer the same setup questions again.

With the report-builder skill from Anthropic's Small Business plugin, Claude begins by looking for an existing definition. It reads `reference/saved_reports.md`, and it also checks the working directory for `report-definitions.md`, which is where definitions are saved when the skill folder isn't writable. When the owner says "same report as last time," says "run the weekly one," or names a report that already has a definition, Claude skips straight to pulling the data. The skill's reason is that re-interviewing someone about a report they already defined "is the fastest way to make this skill feel broken." Only if nothing matches does Claude go on to build a new spec.